**Worked example: month-end payroll and invoicing with Qonto's operator agent**

Consider a small-business owner who banks with Qonto and reaches month end with 15 or 20 pay slips and a list of clients to bill. Anthropic's customer case study on Qonto describes this work before and after the company added agents that run on Claude.

**Before the agents.** The owner made a separate manual transfer for every pay slip, then re-keyed each invoice from a CRM or spreadsheet. Cash flow stayed in a hand-built spreadsheet, and account data did not inform decisions. Financial admin took up to 8 hours each month, according to Forrester's analysis for Qonto's customers.

**With the operator agent:**

1. The owner drags the pay slips into Qonto.
2. The operator routes the request to a specialized agent scoped to that task, which handles it end to end.
3. All the slips are prepared as one "bulk transfer."
4. A review screen shows just enough to approve, and nothing sends until the owner confirms.
5. For billing, the owner drops in a CSV of clients, the agent drafts every invoice, and the owner confirms before sending.

The confirmation steps follow a general rule: any action with a financial or customer relationship impact requires user confirmation. On the most sensitive use cases, deterministic checks, which are checks that do not rest on the model's judgment, sit alongside the model. Sophie Cornay of Qonto's AI Lab said, "AI doesn't reduce responsibility, it changes where it sits."

**Reported results.** Qonto said payroll ran 5X quicker and client invoices took 3X less time to create. Bank transfers went out 2X faster, with no beneficiary search, amount entry or reference copying.